**Claude's default response to a JSON request**

The default JSON response from Claude, as illustrated in the Claude Academy course "Claude with Amazon Bedrock" (no model version is specified), typically has three pieces: a markdown header, the JSON inside a ```` ```json ```` code block, and a closing sentence of explanation. For an AWS EventBridge rule it looks like this:

````markdown
# EventBridge Rule
```json
{
  "source": ["aws.ec2"],
  "detail-type": ["EC2 Instance State-change Notification"],
  "detail": {"state": ["running"]}
}
```
This rule captures EC2 instance state changes when instances start running or stop.
````

Someone using an app that displays this text cannot copy the entire response. They have to select the JSON portion by hand.